**Update Slack Channel is all-or-nothing**

Update Slack Channel, the beta Claude API endpoint that changes a Slack channel's Claude Tag settings (`POST /v1/organizations/claude_tag/slack_channels/{id}`), handles each request as a whole. If any value in the request is refused, no setting in that request is stored. For example, a request that changes three settings and has one value refused stores none of the three, including the two that were acceptable.